**Q: Starting a Zoom login with both CSRF protection and PKCE. What do I generate, and what goes in the session?**

Two things are generated and two are stored. In the combined state + PKCE example from the Zoom plugin's OAuth skill (a partner-built plugin in Anthropic's knowledge-work-plugins repository), the `/auth` route begins this way:

```javascript
const state = crypto.randomBytes(16).toString('hex');
req.session.oauthState = state;

const { code_verifier, code_challenge } = generatePKCE();
req.session.pkceVerifier = code_verifier;
```

The `state` value, used for CSRF (Cross-Site Request Forgery) protection, comes from 16 random bytes encoded as hex and is saved as `req.session.oauthState`. The PKCE pair, which protects against authorization code interception, consists of a `code_verifier` and a `code_challenge`. Only the verifier is saved in the session, under `req.session.pkceVerifier`; the challenge is placed in the authorization URL.